**Can a Claude agent run by itself on a timer?**

*I'm new to Claude Managed Agents. I'd like my agent to produce a report every morning, and I was about to write my own scheduler that starts sessions. Is something built in?*

Scheduled deployments do this. In Claude Managed Agents (beta, header `anthropic-beta: managed-agents-2026-04-01`), a scheduled deployment runs an agent on a recurring cron schedule. Each time the schedule fires, a session is created, so your morning report gets a new session for every firing.

You can recognize deployments by their IDs, which start with `depl_`. They're managed under the `/v1/deployments` endpoints, or through `client.beta.deployments` in the Python and TypeScript SDKs.